A parser for the Claude Compliance API Activity Feed can be split into a shared part and a per-type part. The shared part reads a unique string in `id`, an RFC 3339 timestamp in `created_at`, the pair `organization_id` and `organization_uuid`, the performer in `actor`, and a label in `type`. The per-type part handles extras: a `claude_chat_created` record has `claude_chat_id`, while a file event has `claude_file_id`. The structure that combines both parts, repeated for each element of the response's `data` array, is called the Activity object.